A chat GUID is the key that the Claude Code iMessage plugin uses to identify a group chat. It has the form `iMessage;+;chat…`, for example `iMessage;+;chat123456789012345678`. Messages.app does not expose these identifiers. They can be read from two other places: the `chat_id` field in the output of the `chat_messages` tool, and the server's stderr log, at the point where the server drops a group message.